**Some of our Anthropic groups were made by hand and others came from our identity provider. I believe Terraform can show which is which. Can it?**

It can. The `anthropic_rbac_group` resource in the Anthropic Terraform provider has a read-only String attribute, `source_type`, that tells how the RBAC Group was created. Two values are available:

- `"direct"` marks a group created directly, for example in the organization's admin settings.
- `"scim"` marks a group provisioned by the identity provider.

Because `source_type` is read-only, it is not an argument you set in your configuration. A group someone made in the admin settings shows `"direct"`, and one your identity provider supplied shows `"scim"`.